Both parties to a customer-pays arrangement on the Claude API can call it off. On the developer's side, the back end can do so through the API, or an Admin of the organization can unlink the customer in the Claude Console. On the customer's side, unlinking the app does it. There are also rarer causes. Afterward, any request billed to that customer is refused. What has ended, in the vocabulary of Linked billing (beta), is the connection between the customer's organization and their user profile.